Links in a veterinary supply distributor's internal wiki point to transcripts of cloud Cowork work, fetched live when someone clicks. Most old links still open, yet a few now fail with 404 Not Found, and nobody remembers deleting anything.

In the Compliance API (Claude Enterprise only), Cowork in the cloud produces remote sessions, and remote session transcripts have no default retention period. That explains why the old ones survive. One group is tied to something else, though: a cloud session that Claude started from a chat is deleted together with that chat. This holds when the organization's custom conversation retention period is what deletes the chat.

The messages endpoint answers 404 for deleted sessions, and the Compliance API cannot recover them. The wiki should save a copy of each transcript when the link is created, paging until `next_page` is `null`.